When the same production work order or lot number turns up twice in a plant's data, three explanations are possible: a real duplicate that ought to be deleted, a correction added as a new row instead of overwriting the original, or two systems assigning numbers from the same range to different things. The mismatch reference for the data-consolidate skill in Claude for Manufacturing lists these three as the meanings of Class 8, its duplicate-key class.